**Why a null value erases a service account's description but not its role**

A client that fills every untouched field with `null` when editing a service account (a named non-human identity in an organization) will keep the account's role but lose its description. The two fields read `null` differently: for `organization_role` it means no change, and for `description` it means clear the text, which is then saved as an empty string. To preserve the description, omit that key. This behavior belongs to the Claude API's beta Update Service Account endpoint.